Two symptoms in PHP uploads to the Claude Files API share one origin. In the first, the call throws a `TypeError` because a raw `fopen()` handle was passed. In the second, the uploaded file contains only a path, because a plain string is sent as the file's contents instead of being opened from disk. Both trace back to `file:` in `$client->files->upload()`, which takes a `FileParam` or a string in the Anthropic PHP SDK (0.43.0 or later, no beta header). Wrapping the handle fixes both:

```php
use Anthropic\Core\FileParam;

$file = $client->files->upload(
    file: FileParam::fromResource(fopen('upload_me.txt', 'r'), contentType: 'text/plain'),
);
```